Spend on Claude Tag, the Claude product in Slack, can be split by what kind of activity caused it. Direct messages report as `dm`, someone addressing Claude in a channel or thread as `engaged`, unprompted responses as `proactive`, scheduled routines as `scheduled`, and watching a channel on request as `monitoring`; more categories may appear later. The legacy `GET /v1/organizations/analytics/cost_report` (Claude Enterprise, `read:analytics`) reports this in `claude_tag_category`, only when grouped by it. Other usage shows null.

```bash
curl -G https://api.anthropic.com/v1/organizations/analytics/cost_report \
    -H "Authorization: Bearer $ANTHROPIC_API_KEY" \
    -d 'starting_at=2026-09-01T00:00:00Z' \
    -d 'group_by[]=claude_tag_category'
```